**Q: I connected Google Drive to Claude, so that covers editing my Docs and Sheets too, right?**

Editing is handled by different connectors. The Google Drive connector lets Claude search your Drive, read the files it finds, and make changes such as creating a file. When you want Claude to edit a Google Doc, a Google Sheet, or a Google Slides file, connect the separate connector for that app: Google Docs, Google Sheets, or Google Slides. All three are in the Connectors directory at claude.ai/customize/connectors. For example, the Google Drive connector is enough for Claude to read a budget spreadsheet and report which lines are over plan, while having Claude edit that Sheet calls for the Google Sheets connector.